**Q: After I create a Message Batch on the Claude API, do I need a second call to start it? I assumed batches sit in a draft state until you trigger them, and then finish in a few minutes.**

Neither assumption holds. A Message Batch, which is a group of Messages API requests submitted together with `POST /v1/messages/batches`, begins processing immediately once it is created. Creating the batch is what starts it, so check your requests before you send them.

As for timing, batches can take up to 24 hours to complete. Plan any job that depends on the results around that 24-hour upper bound instead of expecting them within minutes of submission.